**Four environment variables for the Zoom WebSocket example**

Four environment variables supply the settings for receiving Zoom events over a WebSocket in the example client. `ZOOM_ACCOUNT_ID` becomes `accountId`, `ZOOM_CLIENT_ID` becomes `clientId`, `ZOOM_CLIENT_SECRET` becomes `clientSecret`, and `ZOOM_SUBSCRIPTION_ID` becomes `subscriptionId`, each read in this form:

```javascript
subscriptionId: process.env.ZOOM_SUBSCRIPTION_ID
```

The code also requires `ws` for the socket and `axios` for the token request. Those values configure `ZoomWebSocketClient`, the JavaScript class given as the complete example in the Zoom plugin's WebSocket connection reference, which sits in the anthropics/knowledge-work-plugins GitHub repository.